**Plugins and plugin marketplaces outside beta (Anthropic PHP SDK 1.21.0)**

Plugins and plugin marketplaces gained support outside beta in version 1.21.0 of the Anthropic PHP SDK, released on 2026-12-14. The beta plugins methods stopped sending the `ce-plugins-2026-09-01` beta header, because the API no longer needs it. The beta method that writes a plugin's installation setting was renamed from `set` to `update`, which is the name it has outside beta.